To show readable reasoning from Claude Fable 5 or Claude Mythos 5, an application can get summaries but never the raw chain of thought. Summaries must be requested, because the default is `"omitted"`, as it is on Claude Opus 4.7, Claude Opus 4.8, and Claude Mythos Preview. The setting to change is `thinking.display`, and the value is `"summarized"`. When a conversation continues for more turns on the same model, send the thinking blocks back exactly as received.